**Deployment log: bringing up an MCP tunnel host with Docker Compose (Claude Enterprise)**

Deployment directory: `/opt/mcp-tunnel`. Certificate option: **Your own CA**. Setup already ended with `init completed successfully`.

**14:02.** Stored the connect token, which must be in `data/connect-token` before the stack starts. The prompt is silent, and an empty entry writes no file.

```bash
(
  sudo -v && printf 'Connect token: ' && read -rs TOKEN; echo
  [ -n "$TOKEN" ] && printf %s "$TOKEN" |
    sudo install -m 0400 -o 65532 -g 65532 /dev/stdin data/connect-token &&
    sudo ls -l data/connect-token
)
```

The file has mode `0400`, with owner and group `65532`. The listing showed 14:02 and a size above zero, which are the two things to look for.

**14:04.** Started the stack from the deployment directory.

```bash
docker compose up -d
```

**14:06.** Tested certificate renewal by hand before scheduling it.

```bash
cd /opt/mcp-tunnel && docker compose run --rm -T setup renew-cert --output=dir:/data --renew-before=720h
```

The log said `server certificate not yet due for renewal; skipping`, as expected on a new install. The command renews the 90-day certificate only when 30 days or less remain. Scheduled it daily with a failure alert.

**14:12.** Checked the connection.

```bash
docker compose logs tunnel-client | grep -E "relay authenticated|at capacity"
```

The `relay authenticated` lines named both routes, and `at capacity` didn't appear. That matches a healthy install.

**Still open.** The Owner has to add the custom connectors in claude.ai. After that, a member makes a tool call through the tunnel, which is the only proof that the domain and the certificate are correct.